Judging a migration rulebook needs a baseline translation made without it, and a single glimpse of the rules would end its value as a baseline. One agent is therefore kept unaware that the rulebook exists. It works outside the repository on copies of the chosen files, with no checkout that could expose the rulebook or inventory, and is told only to write them natively as a fluent engineer of the target language would. In the Claude Code Migration Kit's `prompts/03-stress-test.md`, this agent is Translator B.